An administrator at a logistics company, Wen, spent an afternoon searching a vendor's portal for a place to create an app and copy an ID, so that dispatchers could log in to the vendor's server from Claude Desktop. She then read that the vendor's identity provider (the OAuth service it runs) supports dynamic client registration, which lets applications register themselves.

In that case Wen has nothing to create. In the Enterprise Admin Console, on the **Connectors** page under **Desktop 3P**, she finds the remote entry under **Managed MCP servers** and sets its **OAuth** menu to **Auto-register (dynamic client registration)**. She registers nothing at the identity provider and fills in no fields. Claude Desktop registers itself as a client on each device when that user first signs in.